**Calculating context window size from per-iteration usage**

Working out the context window size, or understanding how tokens build up over a server-side tool use loop, depends on the token counts of individual model sampling iterations. The Claude beta Messages API lists those iterations, including the turns of such a loop, in its per-iteration usage array, `BetaIterationsUsage`. For the context window size, the entry to use is the last one among those that describe model sampling. Those are the entries whose `type` is `"message"`, known as `message` entries.